# Five organizations, five routes to Claude usage data

Access to the Usage and Cost Analytics API (beta) depends on how an organization uses Claude. These cases show the differences.

**A design studio on the claude.ai Team plan.** The Admin API is not offered to organizations on this plan. If the studio's company also has a Claude Console organization, it can use the Admin API with that organization.

**A freelancer with an individual Claude Console account.** An individual account cannot create an Admin API key. The freelancer has to set up an organization first, on the Organization settings page at `platform.claude.com/settings/organization`.

**A startup with a Claude Console organization.** Its requests carry a Console Admin API key or some other Admin API credential. An access token with the `org:admin` scope is one such alternative.

**A manufacturer on Claude Enterprise with regional subsidiaries.** Enterprise organizations authenticate with a key scoped `read:analytics`. The primary owner produces it in two steps inside claude.ai: switching on the Analytics API, then creating the key. When headquarters wants figures across the child organizations, it needs a `read:analytics` key created at the parent organization level.

**A team on Claude Platform on AWS.** Its requests are authenticated with the platform's own credentials instead. The same rule covers Claude Models on Google Cloud (Anthropic managed).

| Setup | Credential or prerequisite |
|---|---|
| claude.ai Team plan | Admin API unavailable |
| Individual Console account | Set up an organization first |
| Console organization | Console Admin API key or other Admin API credential |
| Claude Enterprise | `read:analytics` key |
| Claude Platform on AWS, Claude Models on Google Cloud (Anthropic managed) | Platform credentials |